A device key for Claude Desktop is a setting that a device management tool installs on a computer. On macOS it goes in a configuration profile, and on Windows it goes under `HKEY_LOCAL_MACHINE` in the registry. The key applies on that computer whichever account signs in. When a key turns off desktop extensions (local MCP servers packaged as `.mcpb` files) or the extension directory, it takes priority over the organization settings of a Team or Enterprise organization.